Audits, quality assurance reviews and evaluations of a study's safety, progress and data validity are the reasons a trial site opens its clinical records to outside parties. In studies sponsored by or affiliated with the NIH, those parties are authorized representatives of three groups: the NIH, the sponsor and regulatory agencies. They may examine the records and, where applicable law allows, copy them. Both this commitment and an instruction to name who will have record access come from Section 10.1.9 of the NIH/FDA Phase 2 and 3 protocol template found in Anthropic's anthropics/healthcare repository.